**I created a plugin and set its served version. Why can't anyone use it?**

*First time with the Claude Enterprise Plugins API. The upload worked and a version is served, but members don't have the plugin.*

Serving and availability are separate controls. The served version determines which version members get, while the installation setting determines who can use the plugin at all. Serving a version doesn't make the plugin available.

When you create a plugin through the Plugins API, it inherits the default installation setting of its marketplace. Unless someone has set that default, it is `not_available`, which would explain what you see. To open access, set an installation setting for the whole organization or for one group with `POST /v1/organizations/plugins/{plugin_id}/installation_settings/{target}`.